**Someone on our planning call said self-hosting makes Claude Managed Agents a zero-data-retention product. Is that the whole story?**

Only partly. Claude Managed Agents, which is in beta, is not eligible for zero data retention (ZDR). There is one exception, and it has two parts: the Managed Agents deployment is self-hosted, and it falls under Legacy ZDR.

Factor the storage model into your migration plan as well. A Managed Agents session is a stateful resource. The conversation history that a Messages API loop keeps in its own array is stored server-side by the session, and the session's transcript persists until you delete it.